**How does Shopify's Sidekick use Claude? Does a merchant need to write queries?**

For the questions Sidekick handles, the merchant can ask in ordinary words. Shopify deployed Claude to power Sidekick, an AI assistant that translates complex merchant requests into actionable insights. When a merchant poses a question in natural language, Claude converts it into ShopifyQL queries, which previously required technical expertise to produce. Anthropic describes this deployment in its article "How leading retailers are turning AI pilots into enterprise-wide transformation", as one example of a retail organization pulling ahead with AI.